**`claude plugin prune`**

`claude plugin prune` is the shell command that clears out auto-installed dependencies left behind by an uninstalled Claude Code plugin.

```bash
claude plugin prune
```

Auto-installed dependencies are the plugins that Claude Code installed because a marketplace plugin declared that it depends on them. Uninstalling the plugin doesn't take them along, and they stay until this command is run.